**Q: My wrapper script treats exit code 0 from `claude plugin prune` as "dependencies removed". A teammate answered no at the prompt and it still reported success. Bug?**

That is expected behavior in Claude Code. The exit code is `0` whatever you answer at the prompt, so it doesn't tell you whether anything was removed.

Without `--dry-run`, `claude plugin prune` deletes orphaned dependencies (auto-installed plugins that nothing installed needs anymore) only after confirmation. In an interactive terminal without `-y`, it lists them and asks `Remove? [y/N]`. Passing `-y` or `--yes` skips the question, removes them, and prints `Removed N auto-installed plugins: <names>`.

```bash
claude plugin prune -y
```

If your script should always remove the orphans, use `-y` so the result doesn't depend on someone's answer.